**A web tool errors, or an allowed site is refused**

Two symptoms in a Claude Managed Agents (beta) session can share one origin. In the first, calls to web search or web fetch come back as error results while the session keeps running, which happens when the tool has been turned off for the organization. In the second, a site permitted by the tool's `allowed_domains` is still refused, because it also has to satisfy the organization's domain restrictions. An administrator sets both controls on the **Capabilities** page of the Claude Console.